**Event order in a Claude API raw HTTP stream**

A raw HTTP streaming response from the Claude API delivers a message as an ordered series of events. The evaluation answers in the Claude Cookbook guide "Retrieval augmented generation" (published July 2, 2024, recorded on older Claude 3 models) gave this order:

1. One `message_start` event opened the stream.
2. Each content block arrived as a start, delta and stop sequence.
3. `message_delta` events followed the content blocks.
4. A `message_stop` event closed the stream.

Ping events had no fixed position and could appear at any point.